**Does the UGC Video Ads Skills - Automations.app plugin actually make and post the videos for me?**

No. UGC Video Ads Skills - Automations.app is instruction-only, and its listing in the Claude marketplace on claude.com states that it has no built-in publishing, recording or media generation. What the plugin offers is 17 practical skills for authentic user-generated content (UGC) video ads. Those skills produce and review written material such as scripts, creator briefs, caption plans and measurement plans. Filming the footage, generating media and publishing the finished ad all have to happen outside the plugin, since none of those functions is built into it.